**Q: My breakout rooms exist now in the Zoom Windows Meeting SDK. How do I open them and close them again?**

Once rooms are created, the Admin role manages them through the `IBOAdmin` interface. `StartBO()` starts the rooms and `StopBO()` stops them, and both return a bool for success. The breakout rooms example in the Zoom plugin, which lives in Anthropic's knowledge-work-plugins repository, calls `CanStartBO()` before it tries to start. When that check returns false, the example prints advice to check that rooms are created and users are assigned, and it returns without calling `StartBO()`. Here `admin` is the `IBOAdmin*`:

```cpp
if (!admin->CanStartBO()) {
    std::cerr << "[BO] Cannot start BOs - check if rooms are created and users assigned" << std::endl;
    return;
}

bool success = admin->StartBO();
```

To stop the rooms, the example calls `bool success = admin->StopBO();`.